Something looks off in the eval report for a car dealership's Claude-based lead responder, so the developer searches the HTML and then the JSON state file for error messages. Both searches come back empty, and she concludes that nothing went wrong.

Those files cannot support that conclusion. In the hillclimb report tooling, the adapter that reads the run directory returns three diagnostic fields: `warnings`, `errors` and `trace_stats`. `load()` hands them back in memory for `build-report.mjs` to print, and `build-report.mjs` strips all three before it writes `state.json` or `report.html`. The reason is that they can contain absolute paths and filesystem error text.

To read them, she builds under `--check` and watches stderr, the only place they are printed. These top-level diagnostics are separate from the optional `errors` object on a variant, which holds the counts `total`, `by_class` and `truncated`.